**My self-hosted Claude Managed Agents server connects to a second hostname that isn't the issuer URL I configured for SSO. Is that expected?**

It is, if that hostname is the `jwks_uri` host. For each entry in `auth.issuers`, the server fetches the issuer's signing keys from two places: the host in `issuer_url`, and the `jwks_uri` host named in the issuer's discovery document. Compare the hostname you saw with that document. On a network that limits outbound connections, both hosts must be allowed.

To remove these connections, set `jwks_file` on the entry to the path of a JSON Web Key Set file. The server then reads the signing keys from that file and never contacts the issuer. `jwks_file` has no default.